`prefix_binding_mismatch` entries should drive a production alert once per conversation, on the first occurrence, and not by their total. On Claude API models with preserved thinking, such as Claude Fable 5.2, the entry marks a thinking block that no longer matches the conversation before it. The same stale block fails again on every later request that replays it, so a raw count overstates the damage. The first entry shows that a conversation broke and at which turn.